Moving from one client's work to another in the commercial-legal plugin of anthropics/claude-for-legal means changing the `Active matter:` line in the practice-level CLAUDE.md so that it reads `Active matter: <slug>`, where the slug is the matter's short name. Before that edit, the matter-workspace skill checks for `matters/<slug>/matter.md`; when no such file is found, the user is offered `/commercial-legal:matter-workspace new <slug>` to create the matter. After the edit, the user sees a summary of matter.md as a check against landing on the wrong matter. The subcommand that does this is `switch`:

```
/commercial-legal:matter-workspace switch <slug>
```